To trim costs, the team behind a DevOps incident agent lowered its executor model's effort. Logs now show that the agent almost never asks the stronger model for guidance, and fix quality has slipped.

With the advisor tool on Claude Platform (beta), the executor runs the loop and consults an advisor model on demand. Lower effort can collapse that consult rate, and the remedy is to restore the executor's effort. In Anthropic's SWE-bench Pro measurements on earlier models, one pairing consulted on most tasks at default effort and on few once effort was lowered. It then scored below the executor alone at its default effort.

If consultations are rare for other reasons, add a system prompt that asks for them and measure again. The second measurement is needed: on 20 SWE-bench Pro problems, Anthropic's suggested prompt made no clear difference for Claude Sonnet 5.5.